The Zoom Meeting SDK for Linux, a C++ library for headless meeting bots, offers raw data access to both media streams of a meeting. Video is available in YUV420 format, and audio is available as PCM at 32kHz. These formats are listed in the SDK overview of the `meeting-sdk/linux` skill, part of the partner-built Zoom plugin for Claude in anthropics/knowledge-work-plugins.